Once a contract has been reviewed, the business stakeholder still needs to understand the result in a form they will read. A legal team working in Claude Cowork can have the review of an NDA, vendor agreement or SaaS subscription translated into such a business-facing summary. That translation is the job of a skill in the Commercial Legal plugin called /stakeholder-summary.